To locate an unfamiliar class in the Java SDK for the Claude API, ask what job it does and map the job to a package. An exception points to `com.anthropic.errors`, a JSON type to `com.anthropic.core`, and a beta flag to `com.anthropic.models.beta`. A type for the beta endpoint points to `com.anthropic.models.beta.messages`, a non-beta request or response type to `com.anthropic.models.messages`, and a Batch API type to `com.anthropic.models.messages.batches`. Clients are found in `com.anthropic.client` and `com.anthropic.client.okhttp`.

```java
import com.anthropic.models.beta.AnthropicBeta;          // beta flags
import com.anthropic.models.beta.messages.BetaMessage;   // beta endpoint
import com.anthropic.errors.NotFoundException;           // exceptions
```